A comic publisher logs how each bulk lettering check ended by listening to the live stream. For projects that an editor put away or removed mid-job, the log row stays blank.

Each check is a dynamic workflow run in Claude Managed Agents (beta), and the fix depends on what the editor did to the session.

After an accepted archive, every run still open ends with `result.type: "stopped"`. The run's `workflow_run.status_ended` doesn't arrive on the stream, and neither does the `phase_ended` of a phase that was still open. The app reads them by listing the session's events.

After an accepted delete, no `workflow_run` event reports the end of the session's runs, so there is nothing to wait for. The app can close those rows itself when the delete succeeds. Either request might also be refused with a 400 while a run is open.